**`Timeout` vs `StreamIdleTimeout` in the Anthropic C# SDK: same thing?**

No, they are separate settings that measure different things. `Timeout` is the request timeout. `StreamIdleTimeout` is about silence: it limits how long a stream that has already begun may go without receiving any data before it fails. That idle limit is 5 minutes unless you change it, and assigning `Timeout.InfiniteTimeSpan` removes it entirely.

This client sets a 42-second request timeout and lifts the idle limit on streams:

```csharp
using System;
using System.Threading;
using Anthropic;

AnthropicClient client = new()
{
    Timeout = TimeSpan.FromSeconds(42),
    StreamIdleTimeout = Timeout.InfiniteTimeSpan,
};
```

Either option can also be supplied through `WithOptions`, which applies a modified configuration without altering the original client.